Lena coordinates volunteers for a community garden in a busy Discord channel. She wants her Claude Code bot to stay quiet during chatter and to answer only two organizers.

In the Discord plugin's `~/.claude/channels/discord/access.json`, every channel entry under `groups` carries two settings. When `requireMention` is `true`, the bot responds only to @mentions and replies. The entry's own `allowFrom` list restricts which senders can trigger the bot, using snowflakes, Discord's numeric user IDs.

```jsonc
"846209781206941736": {
  "requireMention": true,
  "allowFrom": ["184695080709324800", "221773638772129792"]
}
```

The matching command is `/discord:access group add 846209781206941736 --allow 184695080709324800,221773638772129792`. If Lena leaves the per-channel `allowFrom` empty, any member can trigger the bot, though `requireMention` still applies, so with `true` they must mention it or reply to it.